Lower spend with no drop in quality is a goal that has its own command in the claude-api skill. A developer might first run `/claude-api build-eval` to get reviewed inputs, a validated grading method, a runnable script and a baseline number for the Claude app. When saving money was the motive for that work, the command to run afterward is `/claude-api cost-optimize`.